**Handling a `screenshot` or `navigate` call from Claude end to end**

Handling a computer use or browser use action on the Claude API takes one extra field in both directions. On the way in, a member call looks partly like this:

```json
{ "type": "tool_use", "name": "screenshot", "toolset_name": "computer" }
```

Code should route it using the member name and the toolset together. On the way out, the `tool_result` has to state the same toolset, `"computer"` or `"browser"`, or it is rejected. The field doing this work is `toolset_name`.